**Q: A coworker told me tool use is the only way to get structured JSON out of Claude. True?**

No. Tool use is one route, and it's the one taken by the Claude Cookbook recipe "Extracting structured JSON using Claude and tool use" from April 2024. That recipe defines a custom tool whose `input_schema` describes the desired fields, then reads the tool call's input as the JSON result. The same recipe names an alternative for people who want structured JSON without defining any tools: the Claude Cookbook entry titled "How to enable JSON mode." Read that one if you'd prefer to leave tool definitions out of your requests, and use the tool use recipe if you want to describe the output as a schema.